Four strings can refer to one part and still fail every exact match: `PN-4471-B`, `4471B`, `4471-B Rev 2` and `Bracket, Upper, 4471`. In order, they come from an ERP item master, an MES production export, a quality inspection export and a maintenance spares list. The last is a descriptive name and cannot be joined; the other three can be, though not in their raw form. This illustrative part appears in `join-keys.md`, the reference that Claude for Manufacturing's `data-consolidate` skill loads before joining plant data.